# One authenticated request, step by step (MCP TypeScript SDK v2)

This sequence follows a tool call to a remote Model Context Protocol (MCP) server at `https://mcp.example.com/mcp`, whose Express route is guarded by:

```typescript
const serverUrl = new URL("https://mcp.example.com/mcp");
const requireAuth = requireBearerAuth({ verifier, requiredScopes: ["mcp"], expectedResource: serverUrl });
```

**First, the token is verified.** `verifier` is an `OAuthTokenVerifier`, an object you write with the method `async verifyAccessToken(token): Promise<AuthInfo>`. It checks the token against your authorization server, by JWT verification or token introspection. If the token is unknown or expired, it throws `new OAuthError(OAuthErrorCode.InvalidToken, "Unknown or expired token")`.

**Second, the verifier describes the token.** On success it returns an `AuthInfo` with five fields: `token`, `clientId`, `scopes`, `expiresAt` and `resource`. The last is a URL built from the token's audience claim, as in `new URL(claims.aud)`. Omitting `expiresAt` is not an option, because tokens lacking an expiry are rejected.

**Third, the audience is compared.** `resource` is checked against `expectedResource`. Only tokens issued for this server are accepted, so one issued for a different service is turned away.

**Fourth, the MCP handler takes over.** The handler built by `createMcpHandler` uses no sessions, whether the client is on the 2026-07-28 protocol revision or is an older 2025-era client, and both kinds are served from the same factory.

**Last, the identity reaches your code.** The factory can take it as `createMcpHandler(({ authInfo }) => ...)`, and the tool handler finds it at `ctx.http?.authInfo`. That expression is undefined when a server runs on stdio.